A developer building a folder-style browser for a museum's cataloguing agent wants to show two levels of saved notes at once. She asks for a depth of 2 and gets a `400` error.

When listing memories in a Claude Managed Agents memory store (beta), a persistent collection of path-addressed text documents, `depth` controls how far the list goes below `path_prefix`, the directory being listed. Only a few choices are valid. Omitting it or passing `0` lists the whole subtree, `1` lists only the immediate children, and any other value returns a `400` error.

She can fetch the whole subtree and trim it herself, or load one level at a time with the Python SDK:

```python
page = client.beta.memory_stores.memories.list(
    store.id,
    path_prefix="/exhibits/",
    depth=1,
)
```